# Troubleshooting: Code Review ignores a subdirectory REVIEW.md

**Symptom.** You added a file such as `services/billing/REVIEW.md` so that Code Review in Claude Code would apply extra checks to changes under `services/billing/`, on top of the root `REVIEW.md`, and the checks don't show up in reviews.

**Check branch protection.** Subdirectory `REVIEW.md` files are supported on a protected branch. Protect the default branch before you rely on one.

**Check the directory names in the path.** Code Review skips a `REVIEW.md` that sits in or below a subdirectory with any of these names:

- Tests: `test`, `tests`, `__tests__`, `testdata`, `fixtures`, `__fixtures__`, `golden`, `corpus`, `snapshots`, `__snapshots__`
- Examples: `example`, `examples`, `sample`, `samples`, `demo`, `demos`
- Generated code: `generated`
- Third-party code: `vendor`, `third_party`, `third-party`, `thirdparty`, `node_modules`, `bower_components`, `external`, `extern`, `deps`, `godeps`, `pods`, `carthage`, `site-packages`, `contrib`

A name counts at any depth and in any letter case, but only as a whole subdirectory name: `Tests` is a match, while `integration-tests` is not. The fix is to move the checks into the root `REVIEW.md`, or into a parent subdirectory's `REVIEW.md` that Code Review does read.

**Check the size.** The subdirectory `REVIEW.md` files for the paths a pull request changes should total no more than 150,000 bytes. The root file doesn't count toward that figure. When Code Review's check run reports that some of the files didn't fit, shorten them.